**Before I commit the time, I'd like to know the payoff. What should I come away with after finishing the AI Fluency course on Claude Academy?**

Claude Academy names four outcomes for learners who complete "AI Fluency: Framework & Foundations." You should finish with a framework for thoughtful interaction with AI. Second, you should feel confident choosing when and how to work with AI effectively. Practical collaboration skills are the third outcome. The fourth is the ability to evaluate AI-assisted work and to disseminate it responsibly. These results serve the course's larger aim of AI Fluency, meaning collaboration with AI that is effective, efficient, ethical, and safe.